When Model Context Protocol (MCP) community members want to talk through which problems the protocol ought to solve, the matching structure is an Interest Group (IG). When they want to advance a particular solution and jointly produce a deliverable, either an MCP proposal (a SEP) or a community-owned implementation of the specification, the matching structure is a Working Group (WG). This split, problems and discussions on one side, solutions and deliverables on the other, comes from SEP-1302, created 2025-08-05.